Sending an invitation, reviewing those already issued and deleting one by its `invite_...` ID make up invite management in the Claude Admin API. The review step returns pending, accepted and expired invites together, and a deletion answers with an object holding the invite's `id`. Sending has a credential rule: in a Claude Console organization it is a sensitive action, for which the default is to take nothing but an `org:admin` access token. Python code reaches the three operations as `create`, `list` and `delete` on `client.organization.invites`.

```python
client = anthropic.Anthropic()

client.organization.invites.create(email="user@example.com", role="developer")

for invite in client.organization.invites.list(limit=10):
    print(f"{invite.id}: {invite.email} ({invite.status})")
```